A managed identity's local token endpoint supplies the Microsoft Entra token that an Azure workload exchanges for Claude API access, and it differs by platform:

- **VMs and VM Scale Sets:** the Azure Instance Metadata Service (IMDS) at `http://169.254.169.254/metadata/identity/oauth2/token`, with header `Metadata: true` and `api-version=2018-02-01`.
- **App Service, Functions and Container Apps:** the URL in `IDENTITY_ENDPOINT`, with header `X-IDENTITY-HEADER` set to the value of `IDENTITY_HEADER` and `api-version=2019-08-01`.

The second group cannot reach IMDS.